January 5 was the date Anthropic gave for a change to Enterprise access and defaults, which would be updated according to each organization's current settings. An owner could avoid the change by opting out before it happened. Anthropic set out this date and the opt-out condition in the changelog entry announcing Claude Opus 5.6 and Claude Sonnet 5.6.